**Runbook: failed starts and quiet alerts in unattended Claude Code runs**

Use this runbook when nobody is watching a session start. Each entry traces to the Claude Code 2.1.345 notes (December 10, 2026).

**Symptom: an on-demand self-hosted runner fails its health check right after launch.**
On-demand runners were changed to keep trying to register, and `/healthz` gave no answer during that time. Allow the liveness probe two minutes or more.

**Symptom: sessions and plugin installs both fail on a self-hosted runner.**
Look for a custom `git` script installed in git's place. A breaking change altered what Claude Code passes to git, and a script that blocks what it doesn't know can cause both failures.

**Symptom: the server's prompt is still in effect although a wrapper passes its own.**
A breaking change made in 2.1.283 caused text from a wrapper's `--system-prompt` or `--append-system-prompt` to be added to the server's prompt. Switch to the flag's `-file` form to replace it.

**Symptom: log alerts for runners have gone silent.**
Log lines changed in this release. Match `account workload drained` for a runner exit, and match `RefreshToken call:` and `IssueSessionToken call:`.

**Symptom: a scheduled task in Claude Code on the web hit a startup problem but did not fail.**
That can be a retry. Most one-time, Run now and API-triggered runs that met a temporary problem while starting were retried instead of failing. Some such runs can still fail, because the change covered most of them and not all.